Nobody at a ski-resort lift-status app should be able to run the release job's Claude API step until a teammate has approved the release. The developers considered an approval label checked by a script.

Workload Identity Federation (WIF) can tie access to a GitHub deployment environment. In WIF, a GitHub Actions run exchanges its identity token for a short-lived Anthropic access token, provided a federation rule matches. Environment-gated deployments carry a `sub` claim of the form `repo:<owner>/<repo>:environment:<name>`, so a rule for deploy jobs matches the environment by name:

```json
"match": {
  "subject_prefix": "repo:your-org/your-repo:environment:production",
  "audience": "https://api.anthropic.com"
}
```

The second half of the setup happens in GitHub: gate the `production` environment with required reviewers. Branch pushes and pull-request runs present a `sub` ending in `ref:...` or `pull_request`, which this prefix does not match.